**I'm fairly new to this, so check my understanding: with Replicant MCP I just talk to Claude, and it can run my Android builds and look at logs without me learning a special command language?**

Yes, that matches how the plugin is described. Replicant MCP is an Android MCP server in the Claude marketplace, and its listing says that all of its work happens "through natural conversation with Claude." Five kinds of work are covered. You can build and test with Gradle, manage emulators and devices via ADB, automate UI interactions through accessibility services, capture screenshots, and analyze logcat output, which is the Android log output that you asked about. A developer describes the job in ordinary words, and the server supplies the tools for it.